Tomasz maintains a company's MCP (Model Context Protocol) server and does not want every customer who adds it to Claude to register credentials by hand. His server can read a client's details from a hosted metadata document.

That makes **Claude's OAuth client (CIMD)** the right choice in the **OAuth client** setting of Claude's **Add custom connector** dialog. Some forms of the dialog label it **Use Claude's published identity**. It is the recommended option. The server reads Claude's client details from a Client ID Metadata Document (CIMD) that Anthropic hosts, so the person adding the connector sets nothing up.

The condition is that the server must support this method. Tomasz's does. For a server that doesn't, the other options are **Automatic registration (DCR)**, which works with most servers, and **Your own OAuth client**, which takes a client ID registered with the server.